Amazon Bedrock, a fully managed service that provides foundation models from leading AI companies through a single API, includes Anthropic's Claude models in its selection. Users of Amazon Bedrock can easily experiment with the Claude models there. They can also evaluate them against their own use case, which means checking how the models suit the specific job they have in mind.